**Quick check on mid-conversation tool changes in the Claude Messages API: do `tool_addition` and `tool_removal` play well with async calls?**

Yes, both do, on models that have mid-conversation tool changes (a beta feature). A custom tool that you introduce with a `tool_addition` block can have async calls, just as one declared at the start can. In the other direction, a `tool_removal` block withdraws the tool, yet a call that was already made continues to accept late results, meaning results you deliver after the call's first one. A transcription job started before the removal can still report its output. Message threads are the exception to watch: there, expect a 404 `thread_not_found` error for running or late results of a tool that `tool_addition` defined.